Stripping or rewriting headers, or refusing protocol upgrades, conflicts with what an MCP tunnel client in Claude Enterprise needs from an inspecting forward proxy. For traffic to the relay hostnames `elm.relay.anthropic.com` and `maple.relay.anthropic.com`, the upgrade to WebSocket has to be permitted over HTTP/1.1. The headers that have to pass through unmodified are `Authorization` and those matching `X-Relay-*`. These requirements come with the option of inspecting all connections at a forward proxy that intercepts TLS.